An IT administrator at an engineering firm set the company's collector in the Enterprise Admin Console and chose gRPC there. He gave developers `OTEL_EXPORTER_OTLP_CERTIFICATE` pointing to the firm's private CA, yet Claude Code still doesn't trust the collector.

The variable has no effect in this case. When a Claude Code session exports telemetry to the Enterprise Admin Console's collector, it ignores the gRPC certificate variables, `OTEL_EXPORTER_OTLP_CERTIFICATE` included. It uses the HTTP set for mTLS (mutual TLS, with a client certificate), whichever protocol the console has selected.

He should distribute these instead:

```bash
export CLAUDE_CODE_CLIENT_CERT=/path/to/client.crt
export CLAUDE_CODE_CLIENT_KEY=/path/to/client.key
export NODE_EXTRA_CA_CERTS=/path/to/private-ca.pem
```

`CLAUDE_CODE_CLIENT_KEY_PASSPHRASE` is an optional addition. `NODE_EXTRA_CA_CERTS` is the one that makes Claude Code trust a collector that uses a private CA.